Kwame is designing a progress view for a deployment assistant: typing indicator, tool banner, then a done mark. Before writing the state machine he needs the exact sequence his code will see when the agent says something and then calls a tool.

The Claude Agent SDK, with partial messages enabled, delivers such a response in this order, where `StreamEvent` wraps a raw API event and `AssistantMessage` is a completed content block:

```text
StreamEvent (message_start)
StreamEvent (content_block_start) - text block
StreamEvent (content_block_delta) - text chunks...
AssistantMessage - complete text block
StreamEvent (content_block_stop)
StreamEvent (content_block_start) - tool_use block
StreamEvent (content_block_delta) - tool input chunks...
AssistantMessage - complete tool_use block
StreamEvent (content_block_stop)
StreamEvent (message_delta)
StreamEvent (message_stop)
... tool executes ...
... more streaming events for next turn ...
ResultMessage - final result
```

The tool runs after `message_stop`, and further events follow for the next turn, so `message_stop` isn't the end of the work. Kwame's done mark belongs on `ResultMessage`, which carries the final result.